Can an application keep sending requests to an Opus model once a newer Opus has become current? For the model released on May 28, 2026, the answer is yes: it is still available and will not be retired before May 28, 2027. That date is the earliest possible retirement. Anthropic does advise considering a move to Claude Opus 5.6. The model in question is Claude Opus 4.8, and its status is "Active (legacy)".